**Roughly a tenfold token gap between two ways of making ten calls**

Take a task that needs 10 tool calls. Made directly, they consume about 10 times the tokens that they would if one script made them and returned a summary. The figure is a rough example rather than a guarantee, since workload shape changes the real saving. The cheaper route in this comparison is programmatic tool calling on the Claude API, in which Claude's code invokes the tools through code execution version `code_execution_20260120` or later.